A Microsoft 365 administrator has been told to roll out Claude inside Excel, Word, and PowerPoint, and she is searching her inbox for an installer that never arrived.

She can fetch the file herself. Claude for Microsoft 365, in early access in Claude for Government, is installed through a manifest, a small XML file that tells Office where to load the add-in from. The agency's Claude for Government host serves it at a fixed path:

```text
https://<claude-for-government-host>/office/manifest-fedstart.xml
```

She opens the address in a browser and saves the file; GCC High and DoD tenants first append `?officecdn=gcch` or `?officecdn=dod`. Next she opens the saved file and checks that the `SourceLocation` line names her Claude for Government host. If the line doesn't name it, or if she is unsure what her host is, she contacts her Anthropic representative.